Operators of a factory-floor maintenance agent notice that, after a declined turn is rescued by another model, the reply no longer refers to the camera stills it had fetched. The equipment manual also shows no cache hit on that attempt.

Server-side fallback (beta, Claude API) sends the request to a different model, and three kinds of context don't reach it:

- **Prompt cache.** A cache belongs to one model, so the fallback model doesn't read what the first model cached.
- **Preserved thinking.** The fallback model answers without any thinking blocks that it can't read.
- **Images from MCP tools.** These are left out once a fallback model takes over, and no error signals it.

Because the image omission is silent, the agent shouldn't assume that a fallback answer took the camera stills into account.